Estimating input spend for a Claude chatbot with a long, stable system prompt means pricing three kinds of tokens. Anything left uncached is billed as regular input. The stable part costs a quarter more than base input when it is stored for five minutes. Later requests that reuse it pay only a fraction of the base input price, and that fraction has to be looked up for the model in use because it is not uniform. The second and third items are the cache writes and cache reads of prompt caching.